**Q: We have five Okta service apps that all need Claude, and honestly I'd love to maintain just one federation rule for the lot. Good idea?**

Create five rules instead, one for each app. For Okta with Workload Identity Federation, where an Okta JWT is exchanged for a short-lived Claude API access token, the recommended practice is a separate federation rule per service app, with no sharing across apps. Each rule can then set `subject_prefix` to that app's full Client ID, without a trailing `*`, and match the audience `https://api.anthropic.com`. Widening one rule by dropping `subject_prefix` would reach further than your five apps: it would match every service app on the authorization server, since they all have the same issuer.